**I've contributed to plenty of open source projects. What's the exact pull request workflow for anthropics/k12-teacher-skills?**

The CONTRIBUTING.md for anthropics/k12-teacher-skills sets out six steps in order. You begin by forking the repository and creating a branch from `main`, and then you make your changes. Third, you add tests or update existing ones as appropriate. Fourth, you update the documentation, a step that applies if your change affects public APIs or user-facing behavior. Fifth, you run the test suite and confirm that all tests pass. Finally, you open the pull request and write a clear description covering both the change itself and the motivation behind it.